After a shutdown, the compromised entry no longer appears in the list that a fitness-studio booking company's Owner is viewing, and she assumes its credentials died with it. The entry was the MCP tunnel in Claude Enterprise that reached the class-schedule server.

Archiving a tunnel closes its connections but leaves its tokens unrevoked, so the Owner revokes them as a separate step:

1. On the **Tunnels** page, set **Status** to **All**.
2. Open the archived tunnel.
3. Revoke every token under **Setup tokens** and every token under **Connect tokens**.
4. If a revoke fails, tell the engineer who runs the stack.

This step has one exception: it is skipped for a tunnel whose banner said "This is a beta tunnel." The booking company's tunnel carried no such banner, so she works through both lists.